**Resolving `This user profile already has an active connection`**

`This user profile already has an active connection` begins the `error_description` of `user_profile_already_linked` in Claude Platform OAuth linked billing (beta). The person might be signed in to an account that can't approve for the linked organization. Unlinking stops billing this profile's customer, so first ask whether they want to move to another organization. If they stay, keep the connection, and if an approval is still needed, have someone with the Admin or Billing role in the linked organization approve with the same profile. If they move, follow the procedure for moving a customer to another organization.